**Is a server tool or MCP connector call still pending?**

Before building the next request, an application that uses async tools on the Claude Messages API has to know whether the response left a server tool call or an MCP connector call without a result. The test uses only the response's own blocks. Take the call's `id`, scan the blocks that follow it, and look for one whose `tool_use_id` equals that value. Finding none means the call is pending, and the API will run it on the next request. Apply the test to every block of type `server_tool_use` or `mcp_tool_use`.